**Once a custom tool call shows up as permitted, it stays valid until I get around to it, right? My worker sometimes lags a bit. (Claude Managed Agents)**

That assumption doesn't hold. A custom tool call can close in the gap between its arrival and the moment your application executes it, and an interrupt of the session is one way that happens. A closed call should be skipped, even if its `evaluated_permission` was `allow`, or was `ask` and you approved it.

So a lagging worker has two questions to answer right before execution: is the call permitted, and is it still open? The tool runners in Python SDK 2.16.0, TypeScript SDK 1.16.0, Go SDK 2.17.0 and later handle this logic for you, although your application still confirms `ask` calls. Permission policies are in beta.